Two colleagues at a fund are checking how heavily indebted one of their companies is, and they get different answers. One divided total borrowings by this quarter's earnings, and the other used different inputs. They want to know which calculation appears in the review that Claude drafts.

The portfolio-monitoring skill in Anthropic's anthropics/financial-services repository defines the leverage ratio as Net Debt / LTM EBITDA. The numerator is net debt, and the denominator is EBITDA on an LTM (last twelve months) basis. Total borrowings over one quarter's earnings does not match that definition.

The ratio is one of the skill's financial key performance indicators, listed alongside cash balance and net debt and the interest coverage ratio. To match the skill's figure, the colleagues should divide the company's net debt by its LTM EBITDA.